`updatedInput`, the input that PreToolUse and PermissionRequest hooks supply for a tool call in Claude Code, has been validated like Claude's own input since version 2.1.300. The validation has two effects. Keys that are unknown get dropped. If the tool rejects the input, the call is denied.